Grouping Claude Code's Bash calls by the kind of program they ran is possible with two trace attributes that skip wrappers like `sudo` and report on the first real program. The program itself, for instance `git`, lands in `bash_argv0`. Its category, drawn from a fixed list that includes `vcs` and `package_manager`, lands in `bash_command_class`, which reads `unparsed` if Claude Code couldn't parse the line. An unlisted program yields `other` in both. They sit on the `claude_code.tool` span of the beta OpenTelemetry traces, from v2.1.268 onward.